**Did Team plans ever get the thing where Claude grabs login codes for you during a browser task?**

Yes. Anthropic's Claude changelog announced on December 18, 2026, that having Claude find two-step verification codes during a browser task had become generally available on Team plans. A two-step verification code is the extra code a site asks for partway through a task, and with this feature Claude looks for it in a connected app, such as your email, and fills it in once you give your OK. Team was not the first plan to get it. At the time of that announcement the feature was already available on the Pro, Max, and Ultra plans.